**Q: I can fetch a Zoom floor map from the `floor_map` path, so deleting it must be a DELETE on the same URL, yes?**

No, each floor map action in the Zoom Rooms API has a different path. The inventory in the partner-built Zoom plugin for Claude (`rooms.md`, repository anthropics/knowledge-work-plugins) lists them under the Workspaces tag, relative to `https://api.zoom.us/v2`:

```
POST   /workspaces/floormap/files
GET    /workspaces/locations/{locationId}/floor_map
DELETE /workspaces/{locationId}/background
```

The POST (`AddOrUpdateAWorkspaceFloorMap`) both adds and updates a workspace floor map. The GET (`Getlocationfloormap`) retrieves the floor map for a workspace location. Deletion (`DeleteWorkspaceFloorMap`) goes through the `background` path, which also lacks the `locations` segment that the GET path has.